**Q: To download a Zoom Phone voicemail, I just pass the voicemail ID to the download endpoint, don't I?**

No, the download path is keyed by a file ID, not the voicemail ID. The Zoom Phone API operation is:

```
GET /phone/voice_mails/download/{fileId}
```

Its operation ID is `phoneDownloadVoicemailFile`, and the Zoom plugin's rest-api reference (anthropics/knowledge-work-plugins) summarizes it as "Download a phone voicemail". The parameter `{voicemailId}` belongs to a different path, `/phone/voice_mails/{voicemailId}`, which handles getting details, updating read status and deleting. Like every Zoom Phone path in that reference, the download path is relative to `https://api.zoom.us/v2`.